**Subagent IDs and teammate IDs in Claude Code**

Subagent IDs, which an LLM gateway sees in the `x-claude-code-agent-id` request header, are newly generated every time Claude Code spawns a subagent. Two spawns therefore produce two different IDs. Teammate agents follow another rule. A teammate is a named member of an agent team, and its ID is based on that name and stays stable, so Claude Code reuses the same ID when the teammate reconnects.